Six components, named follow-up, heads-up, prep-me, what-did-we-say, what-do-i-owe and where-things-stand, make up one plugin in the Claude marketplace. They cover drafting, unprompted notices, meeting preparation, cited answers, open commitments and current state, all drawn from Grain meetings. The plugin that bundles the six is Meeting Memory by Grain.